Model and tool version have to match when trying Claude's computer use in the `computer-use-demo` reference implementation. Claude Opus 5.5 on the Claude API, for instance, accepts only `computer_toolset_20260801` and returns a 400 error for earlier versions. To run the demo on that toolset, a developer chooses a model that supports it and then selects the toolset in the web interface. The place to make that selection is in the sidebar, under the label **Tool Versions**.